**How much answer room a Word worksheet gets**

A full written explanation or an exit ticket that needs more than the default space gets a height of 130–150, and a short extension question in the same situation gets 90–110. Otherwise no height is given, because the renderer sizes the open space by grade: much more for lower grades, ruled lines for K–5 prose answers, and an open area for drawing in math. The values go in the `height_pt` field of a `workspace` block, under the Word rendering rules of the `k12-lesson-differentiation` skill in anthropics/k12-teacher-skills.